Imagine that a first request asks Claude Sonnet 5.6 for three names for a bakery, and a second request contains only "Shorten the second one." The second request includes no list to refer to, and the Claude Messages API doesn't carry anything over from the first. The fix is to put the original question, the reply and the follow-up together in `messages`. This behavior is the API's default statelessness. The exception is message threads, a beta feature in which the API keeps the conversation.